Once a Zoom project has been routed to a meeting-embed workflow, the remaining work can involve real meeting joins, SDK behavior that differs by platform, authentication and join flows, waiting room problems, or meeting bot patterns. The partner-built Zoom plugin in the anthropics/knowledge-work-plugins repository on GitHub has a Zoom Meeting SDK reference for that stage. The file is `partner-built/zoom-plugin/skills/meeting-sdk/SKILL.md`, the skill's name is `build-zoom-meeting-sdk-app`, and its slash form is `/build-zoom-meeting-sdk-app`.